`metadata.quickstart="assistant-ui"` is the tag a session needs in order to appear in the sidebar of the assistant-ui × Claude Managed Agents quickstart. Sessions created by another quickstart or in the Console don't carry it, and `ownedSession()`, the ownership check in `lib/owned-session.ts`, filters them out. This is intended behavior, so a sidebar that is empty even though the workspace contains sessions does not indicate a bug.